**Billing a customer whose access token has expired**

An expired customer access token doesn't block billing under the default Linked billing configuration. Your operator service account can still charge that customer, or any other linked customer, by doing two things in the request: naming the customer's user profile, and putting `bill_to: "user_profile"` in `billing_policy`. The customer's own OAuth token plays no part in such a request. Claude Platform OAuth, a Beta Service, calls this default behavior operator-only authentication.